A service that wants to be notified when a Claude Managed Agents session changes state can let Anthropic make the call. After registration in the Console, Anthropic POSTs each state transition to the HTTPS endpoint that the service provides. Expect only IDs in the body, not full content, and expect the payload to be HMAC-signed. This delivery method is called webhooks.